`telemetry_destinations.create`, found under `client.organization` in the Anthropic Python SDK, registers the OTLP endpoint to which the Claude API sends OpenTelemetry spans. It requires admin credentials for your platform and returns an object with an `id`.

```python
client = anthropic.Anthropic()

destination = client.organization.telemetry_destinations.create(
    endpoint_url="https://gateway.example.com/otlp",
    headers={"authorization": "Bearer YOUR_OBSERVABILITY_API_KEY"},
    traces={"content_mode": "metadata_only"},
    workspaces={"type": "all"},
)

print(destination.id)
```

Replace the URL and headers with your observability platform's values. Once delivered, traces are held by that service, outside Anthropic, under its retention and access controls.